Each Claude for Government organization is linked to exactly one billing account, the account where an agency's credits and seats live. The link is not required to be one-to-one. Several organizations can share the same billing account, or every organization can have a billing account of its own. What stays fixed is that a single organization is never linked to two accounts.